More than 700 actions is the figure MakeBox AI gives for its full set of GoHighLevel tools. By the company's account, those actions span conversations, calendars, deals, workflows, invoices, emails, social posts and AI agents, among other areas. MakeBox AI states that the whole set, and not just the part dealing with contacts, comes with its Claude plugin Contact Manager for GoHighLevel.